Week-over-week movers in the Claude for Manufacturing morning report are never read off an earlier page. They come from stored day records, one per production day, held in the dashboard's own `pulse_days` collection under a key of the form `<site>_<YYYY-MM-DD>`. Running the report again for the same day overwrites that day's record on the same dashboard, which makes the run idempotent. These records are written by the `morning-plant-pulse` skill.